**New to this. I created a Claude message thread and got a reply. What goes in my second request?**

Send only what is new since that reply, and tell the API which response you're following. In message threads (beta, on the Messages API) this is called a continue request. The relevant parts of the `POST /v1/messages` body look like this:

```json
"messages": [{"role": "user", "content": "Can you shorten that?"}],
"thread": {"type": "continue", "previous_message_id": "<previous response id>"}
```

Replace the placeholder with the `id` of the response you just received. The earlier messages and Claude's reply are already stored with the thread, so they stay out of `messages`. Omit `system` and `tools`, keep the same `model`, and include the `message-threads-2026-08-12` beta header again.